To learn which Conditional Access policy is stopping Microsoft 365 from working in Claude, an admin needs the failed sign-in entry, since its Conditional Access tab gives the policy's name. Looking at the member's own sign-in rarely helps: it sits on the interactive tab and usually appears successful. For Claude's Microsoft 365 connector, the failure is normally found by going to Sign-in logs in the Microsoft Entra admin center, filtering by the affected member, and working in the User sign-ins (non-interactive) tab.